An engineer's personal Claude account has closed, and he finds an email with a link to download his data. He clicks it three days later and it doesn't open. His first thought is to request another copy.

That isn't possible here. A Claude data export link normally expires 24 hours after creation and can be replaced by repeating the export, but a link that was emailed because a personal account closed is an exception: the user can't repeat that export. If the link has expired or won't open, he should contact Support soon. Timing matters because the export can't be sent again once the account's data is deleted. If he belongs to an organization, one of its owners may need to reach out to Support on his behalf.